During a code review of a tutoring app, someone asks which edition of Claude's interface the backend talks to. The developer searches the Python code and finds nothing that chooses one:

```python
from anthropic import Anthropic

client = Anthropic()

message = client.messages.create(
    max_tokens=1024,
    messages=[{"role": "user", "content": "Hello, Claude"}],
    model="claude-opus-5-6",
)
```

The request has an API version all the same, because every request to the Claude API uses one. With the Anthropic Python SDK (the `anthropic` package), requests use the API version that was current when the SDK's major version was released. The answer to the reviewer's question thus depends on the installed major version of the package.

To find it, the developer imports `anthropic` and runs `print(anthropic.__version__)` in the backend's environment. As a reference point, SDK version 2.0.0 is the first to use API version `2026-10-21`.